For presenting results, the tres-cost-basis skill in the TRES Finance plugin for Claude Code recommends an HTML dashboard file. It holds styled tables for both asset groups (those with cost basis data and those without) plus a summary of financial issues. Claude saves it to the outputs folder and shares the link with the user. Fiat values >= $1M are written as "$X.XXXM", values >= $1K as "$X.XXK", and anything smaller as "$X.XX". Gains take a "+" prefix and losses a "-" prefix.